**I hit "Raw mode is not supported" installing an older Claude Code version. Won't rerunning just fail the same way, since that bug is in the old version?**

Rerunning usually works, because the script runs the latest release's `install` command even when you ask for an older version. Since v2.1.246, that command skips the approval dialog for server-managed settings that caused the error. On macOS/Linux:

```bash
curl -fsSL https://claude.ai/install.sh | bash
```

In Windows PowerShell:

```powershell
irm https://claude.ai/install.ps1 | iex
```

Afterward, `claude --version` prints the version that was installed. A rerun won't help if your organization's startup configuration waits for the settings fetch, such as with `forceRemoteSettingsRefresh`. In that case the dialog still appears and a piped install still fails.